**EDR sensors in Claude's virtual machine**

An endpoint detection and response (EDR) sensor that runs inside Claude's virtual machine gets no proxy settings from Claude Desktop on 3P. The app does not hand it a proxy pinned with `egressProxyUrl` or `egressProxyPacUrl`, and it does not hand it the proxy from the operating system's settings either.